A recording studio's scheduling tool reaches Claude through a Claude Enterprise MCP tunnel deployed with Docker Compose. The install began on one machine and later gained two more hosts. The developer wants to know which certificate authority (CA) the install uses, and wonders which machine to log in to.

With added hosts, the command runs on the first host. In the deployment directory there, on release 3.0.0 or later, she runs:

```bash
sudo cat data/ca.crt | openssl x509 -noout -fingerprint -sha256 | cut -d= -f2 | tr -d : | tr A-F a-f
```

The output is the CA fingerprint, 64 hexadecimal characters that match one entry under **Certificates** on the tunnel's page. An install that serves its own server certificate skips this command and fingerprints the `ca.crt` of the CA that signed its deployed `tls.crt`. On a release before 3.0.0, she asks the Anthropic account team for the fingerprint.